**Practice problems: model gateways and streaming**

Each problem concerns a self-hosted Claude Managed Agents server that sends model calls through a model gateway. Streaming means that a reply is delivered progressively rather than in one piece.

**Problem 1.** Streaming is on, and the gateway rejects streamed calls. A colleague predicts that quick yes-or-no replies will still get through. Is the prediction right?

*Solution.* No. Rejected streaming takes down every turn, brief or lengthy. Make the gateway accept streamed calls if you can, and turn off streaming as the workaround if you can't.

**Problem 2.** Name the other gateway fault for which turning off streaming is the fallback, and say how its symptom differs.

*Solution.* Buffering that can't be turned off. In that case only long replies fail, while a refusal of streamed calls fails all of them.

**Problem 3.** You have decided to disable streaming. Put these actions in order: (a) set `inference.gateway.streaming` to `false` and apply the change, (b) raise read timeouts, (c) switch to the `gateway` provider if you use another one.

*Solution.* (b), (c), (a). Timeouts come before any change to the provider or to `streaming`. Ahead of (c), remove settings that `gateway` doesn't accept, such as `inference.model_fallback`, or the server won't start.

**Problem 4.** The server has never overridden `limits.model_call_timeout`. The gateway's read timeout is 20 minutes, and a proxy in front of it has a 2-minute read timeout. Is step (b) done?

*Solution.* Not yet. The default limit is 20 minutes, so the gateway matches, but the gateway's proxies need the same value. Raise the proxy's read timeout to 20 minutes.